Activity logging for Claude on Amazon Bedrock comes with a recommendation from Anthropic: log your activity on at least a 30-day rolling basis. The recommendation has two purposes, which are understanding your own activity and investigating any potential misuse. Bedrock's invocation logging service can log the prompts and completions tied to your usage.